**Q: My understanding is that the experts behind the GLG plugin's answers in Claude are anonymous. Is that right?**

The GLG plugin's Claude marketplace listing claims the opposite. It states that "Every response is grounded in named, verified experts from moderated GLG-hosted conversations." By that account the experts are identified by name, they have been verified, and the conversations that the material comes from were both moderated and hosted by GLG. The listing presents this grounding as the source of "primary intelligence", which it says helps users make faster, more confident decisions. These are the listing's claims about the plugin.